**The thinking toggle vanished after I picked Sonnet 5.5 in the Claude app. I just want it to think less. What now?**

Choose a lower effort level. Thinking is the step where Claude works through its reasoning before responding, and in the Claude app it cannot be turned off for Claude Fable 5.2, Claude Haiku 5.5, Claude Sonnet 5.5, Claude Opus 5.5, Claude Fable 5.1 or Claude Opus 5. The toggle doesn't appear for models where thinking is always on, which explains why you can't find it. To make Claude think less on any of these models, click the model name next to the send button, click "Effort," and pick a lower level.